A museum's collections developer has Claude extract a catalog number, a category, and a one-sentence description from object records. Her checker demands identical strings everywhere, so correct descriptions fail whenever one word differs.

Claude Academy's fictional Meridian eval, a set of project reports with expected answers, handles this by grading each field according to its kind. A script checks every field against the expected answer. The project ID and the schedule status must match exactly. The top risk is a sentence, so the script compares it more loosely and allows slight changes in wording. Each report is one task, and a model completes it only when all three fields are right.

Following that pattern, she keeps exact matching for the catalog number and category, loosens the comparison for the description, and counts a record as completed only when all three pass.